# Worked example: two replies from a Claude Code `Stop` hook

A developer wants Claude Code to check the test suite at the end of each turn and writes a hook for the `Stop` event. The hook exits 0 and prints JSON.

**Reply one: block.** When tests fail, it uses the top-level `decision` pattern:

```json
{
  "decision": "block",
  "reason": "Test suite must pass before proceeding"
}
```

`Stop` shares this pattern with `SubagentStop`, `UserPromptSubmit`, `UserPromptExpansion`, `PostToolUse`, `PostToolUseFailure`, `PostToolBatch`, `ConfigChange`, and `PreCompact`. No other value than `"block"` exists for the field. When tests pass, the hook leaves `decision` out or exits 0 with no JSON.

**Reply two: feedback.** `Stop` and `SubagentStop` also accept `additionalContext`, a string passed into Claude's context. It arrives at the end of the turn as non-error feedback, and the conversation carries on so Claude can respond to it:

```json
{
  "hookSpecificOutput": {
    "hookEventName": "Stop",
    "additionalContext": "This repo uses `bun test`"
  }
}
```

Timing differs on other events. A `PostModelSwitch` hook's context, for instance, travels with the next request after the switch.

The sentence is worded as a fact on purpose. Had it been framed as an out-of-band system command, it could trigger Claude's prompt-injection defenses, with Claude showing the text to the developer instead of treating it as context.

If a second `Stop` hook also returns `additionalContext`, Claude receives both values. Should test output copied into the string include an opening or closing system reminder tag, Claude sees it escaped, as in `&lt;system-reminder>`.